A reviewer compares the two sides of a transaction diagram and sees that one arrow shows only a token symbol with no amount. He asks whether data went missing.

A symbol-only label is the last fallback for space in the `tres-tx-story` skill, part of the TRES Finance plugin for Claude Code. The skill builds each label this way:

```
label = amount + " " + symbol
```

It estimates the pixel width as the character count times 7. The available space is the arrow's x-span minus a 20px safety margin. The left gap, from wallet to contract, spans 112px and allows at most 13 characters. The right gap, from contract to wallet, spans 96px and allows at most 11. When a label is wider than the available space, the amount is abbreviated to 1 significant figure. If it is still too wide, the symbol alone is used.